The event `session.status_idle` is what an agent emits on finishing, after it has provisioned a sandbox, run its loop, executed tools and streamed events. Getting to that point starts with the developer creating an agent, then an environment, then a session, and finally giving it work by sending a user event or defining an outcome. That sequence is the minimal launch path for Claude Managed Agents, Anthropic's hosted agent harness.